`GITHUB_BASE_BRANCH` names the base branch that the Sentry autofix quickstart (`managed-agents/sentry-autofix` in anthropics/claude-quickstarts) verifies when its server starts. The server looks for an active GitHub ruleset requiring a pull request on that branch and exits if there is none. The check exists because the Managed Agents sandbox can push: without the ruleset, `git push origin HEAD:main` would bypass review, and Sentry would resolve the issue on the next release. Classic branch protection rules do not satisfy the check, as they exempt repository admins by default and the token usually belongs to an admin.